# Where does the fix go? Sorting sandbox network leaks by layer

Network gaps around sandbox pods in self-hosted Claude Managed Agents on Kubernetes are repaired in different places. Match the symptom to its layer.

**Network plugin.** The `worker` container logs `refusing to start: this pod can still reach` and an address. Confirm that the plugin enforces policies for that address's IP version, IPv6 included.

**Your own rules.** The same log line appears when your network policy or host firewall rule opens the address, and the remedy is to exclude sandboxes from it. One case may produce no log line, because the startup checks can miss it: a policy that gives all pods cluster DNS, which lets sandboxes send data out in lookups. With `egress.mode` set to `closed` or `gateway`, exclude pods labeled `anthropic.com/role: sandbox`, and run the DNS checks from the release archive's documentation at install and after policy changes.

**Node DNS.** When the logged address belongs to a node's DNS server, turn off LocalDNS on Azure Kubernetes Service (AKS) or NodeLocal DNSCache. The latter can also respond at the cluster DNS address. Bring any `gke.dns` value in `cma-values.yaml` into line.

**Node firewall.** A ping from one sandbox to another gets a reply. Every sandbox node needs these commands now and at each boot:

```bash
iptables -w -t mangle -I PREROUTING 1 -i veth+ -p icmp --icmp-type echo-request -j DROP
ip6tables -w -t mangle -I PREROUTING 1 -i veth+ -p ipv6-icmp --icmpv6-type echo-request -j DROP
```

Check `ip link` for the pod interfaces' prefix and write it where `veth` appears. If those interfaces have a `master`, for example `cni0` on k3s, that name replaces `veth+`. Ping again and look for `100% packet loss`.